**One values file was missed**

A research vessel's data team bakes container images into its cluster nodes before each voyage. It runs two sandbox configurations for self-hosted Claude Managed Agents, one for chemistry scripts and one for sonar processing. After the upgrade from 0.16.0, chemistry sandboxes launch and sonar sandboxes don't.

Only one file had been edited. Kubernetes clusters with images preloaded on nodes need `image.pullPolicy` set to `IfNotPresent` when upgrading from 0.16.0 or earlier, or sandboxes don't start. The setting belongs in every sandbox values file, such as `cma-values.yaml`:

```yaml
image:
  pullPolicy: IfNotPresent
```

Adding it to the sonar file corrects the omission. When copying values files into the new archive's top directory, check each sandbox file for this entry.